A student writing his first Mac utility in Swift calls Claude with `try?`. When a request fails, the response is simply `nil`, the window stays empty, and he cannot tell why.

His app uses Claude for Foundation Models, the beta Swift package that drives Claude through Apple's `LanguageModelSession` on the OS 27 betas, including macOS 27. The pattern that fits is a `do`/`catch` block around the session call. Specific cases of `ClaudeError`, the package's type for provider errors that don't map onto Apple's `LanguageModelError`, come first. A general `catch` comes last and receives everything else:

```swift
do {
  let response = try await session.respond(to: prompt)
  print(response.content)
} catch ClaudeError.missingCredential {
  // Prompt for an API key.
} catch {
  // Foundation Models errors (guardrails, context length, decoding) and transport errors.
}
```

With this in place he can ask for a key in one branch and report the remaining failures in the other.